For `egress.gateway.resources.limits.memory`, the value to use is `1Gi` when upgrading self-hosted Claude Managed Agents from 0.17.0 or earlier on Kubernetes with the egress gateway. Set it explicitly in either of two situations: you pass `--reuse-values`, or your sandbox values file has a lower limit. A smaller limit leaves the egress gateway able to run out of memory, which cuts off your sandboxes.